`prefix_mismatch_behavior: "drop_block"` is one recovery from the Claude API's 400 `Invalid signature in thinking block`. It works only with thinking on, not with Claude Sonnet 5.5's `between_tools`. The alternative is a one-time strip of the named thinking block and all later ones, keeping text and tool calls. Strip every thinking block if the history has `role: "system"` messages or two same-role messages in a row. Edited history causes the error on Claude Fable 5.2, Mythos 5.2, Opus 5.6 and Sonnet 5.6 (every account), and on Claude Fable 5.1, Mythos 5.1, Opus 5.5, Sonnet 5.5 and Haiku 5.5 (preserved thinking).